The Anthropic access token is what a SPIFFE workload receives after presenting its JWT-SVID, the signed SPIFFE identity token, in a Workload Identity Federation exchange for the Claude API. Its lifetime comes from one field on the federation rule:

```json
"token_lifetime_seconds": 600
```

That field leaves the JWT-SVID's own lifetime untouched. The Anthropic SDK renews the access token automatically ahead of its expiry.